To see the shares that exist for a particular plugin in an organization, a Python program reads the path /v1/organizations/plugins/{plugin_id}/shares with a GET request. Each share is represented as a `PluginShare`, and the collection arrives wrapped in `SyncPageCursor[PluginShare]`. The Anthropic Python SDK places this operation under the `shares` resource of organization plugins, so the method to call on the SDK client is `client.organization.plugins.shares.list`, with the plugin's ID passed first.

```python
client.organization.plugins.shares.list(plugin_id, **params) -> SyncPageCursor[PluginShare]
```